**`no credential is stored` as a passing result**

An error is the required outcome when a session with no vault asks for a tool on the protected MCP server: its events must include `session.error` showing `no credential is stored` for that server's entry. That run comes second. The run before it uses the grant's vault alone, asks for the MCP tool, confirms the call if it waits, and must yield the tool's answer in an `agent.mcp_tool_result` event. Together they begin the test sequence for workload authorization grants, in beta for self-hosted Claude Managed Agents.